Suppose an application reaches Claude through the Messages API on Claude Platform on AWS, Microsoft Foundry hosted on Anthropic, Amazon Bedrock (bedrock-runtime), or either the Google managed or Anthropic managed form of Claude Models on Google Cloud. If it needs to set a token budget for thinking, two models have available status there: Claude Haiku 4.5 and Claude Opus 4.5. The setting it would use is extended thinking, written as `thinking.type: "enabled"` with `budget_tokens`.